The `cache_control` breakpoint, the marker that ends a cacheable prefix in Claude API prompt caching, belongs at the end of the shared portion when requests have a common prefix and a varying suffix. The shared portion is a fixed preamble such as few-shot examples, retrieved docs or instructions, and the suffix is a final question that differs. If the breakpoint is set at the end of the whole prompt instead, every request writes a distinct cache entry and none of those entries is ever read.